**Files outside session folders when approvals are skipped**

A local file behind a symlink, or located outside a session's folders, used to be read without any prompt when a local Cowork session was set to skip all approvals. Claude Code 2.1.268 replaced that unprompted read with a refusal. The change covers local Cowork sessions in that skip-all-approvals state, and the tool that now refuses these files is the Artifact tool.